**Worked example: comparing a proposed portfolio with the current one**

Suppose an advisor using the portfolio-rebalance-review skill in Anthropic's Claude for Financial Advisors plugin has a draft rebalance plan for the Harrington household and accepts the offer to compare it with the current holdings. The skill's Step 4b directs Claude as follows.

*Saving.* The platform's performance comparison works on saved portfolios, so the proposal must exist as one. Claude saves it as a household following this pattern:

```
"{Household Name} — Rebalance Review {YYYY-MM-DD} (Proposed)"
```

The weights are the post-trade weights from the draft plan (Step 4), and the proxy and exclusion decisions that the advisor made earlier carry forward. Claude doesn't ask permission again, since the offer already said that a portfolio would be saved and the advisor accepted it.

*Reading the result.* Suppose one holding was added recently and the two books share only eight months of history. According to the skill, the comparison tool silently narrows to the window that both portfolios cover. Claude therefore says that the window is short and says that it is eight months, because an eight-month comparison presented as a multi-year one is worse than no comparison at all. The figures are quoted as the platform returned them, without recomputation, along with the advisory fee that the platform applied.

*Writing it up.* The results go into the Before / After section of the drift analysis. Claude states plainly that this is history, not prediction: how the proposed allocation would have behaved over a past period is no claim about how it will behave. The same caveat follows the figures into the Step 5 rationale memo wherever that memo cites them.